The block on accepting the Enterprise Frontier Safeguards (EFS, beta) terms can sit at organization level or company level, even after Anthropic approves you, and **Contact support** is the button for both. An organization that can't accept them sees **Setup isn't open for this organization yet**. A company to which they aren't open can still get the data retention exemption for supported Covered Models in Finish setup, where Legacy zero data retention applies; its page reads **You're approved** with **Set up organizations**. An applicant with neither block sees **Approved** with **Finish setup** and proceeds.